**What columns will I see in the table that the variance-commentary skill in anthropics/financial-services produces?**

Every flagged line gets the same layout. Line comes first and holds the account or caption. Next are Current, Prior and Budget, the three values being compared. After those sit Δ vs prior and Δ vs budget, where Δ means the change or variance, and each of the two is shown both as an amount and as a percentage. The last column is Driver, one sentence that explains the movement from underlying activity and does not restate the number. In this skill from Anthropic's month-end-closer plugin, a line is flagged when its absolute variance meets the firm's materiality threshold or when it is revenue, headcount cost or cash.